# Troubleshooting guide: five common scvi-tools data problems

Anthropic's Bio-Research plugin (repository anthropics/knowledge-work-plugins) has an scvi-tools skill whose data preparation reference pairs five common issues with a cause and a fix. In what follows, `adata` is the AnnData object, `adata.X` is its main data matrix and `adata.obs` holds cell metadata. Find the symptom, then apply the matching remedy.

**If the message is "X should contain integers":** the reference attributes this to normalized data sitting in `adata.X`. scvi-tools needs raw counts, so pass `layer="counts"` to use the layer where they were preserved.

**If the message is "batch_key not found":** the column name given is wrong. Inspect `adata.obs.columns` to see which names actually exist.

**If sparse matrix errors appear:** the format is incompatible. The suggested conversion is:

```python
adata.X = adata.X.toarray()
```

**If a memory error occurs:** the stated cause is too many genes. Subset to highly variable genes (HVGs) first; the reference says scvi-tools works best with 1,500-5,000 of them.

```python
adata = adata[:, adata.var['highly_variable']].copy()
```

**If the data contain NaN:** values are missing, and there are two options, filtering them out or imputing them.

The first two problems are corrected through the arguments given to `setup_anndata()`, the function that registers data for a model. The remaining three are corrected by changing the data: its format, its number of genes or its missing values.